HIPAA-ready API access is designed as an alternative to zero data retention (ZDR) for organizations that handle protected health information (PHI) on the Claude API, so ZDR is not needed on top of it. Under HIPAA readiness, data can be retained with safeguards that protect PHI. ZDR works differently: customer prompts and responses are not stored at rest after the API response is returned, except where needed to comply with law or combat misuse. The two arrangements cover different sets of features.